# How to retire a Google Cloud bucket used for Enterprise Frontier Safeguards

Enterprise Frontier Safeguards (EFS), a beta feature of Claude Platform, can keep a workspace's Sealed Safety Data in a bucket in your own cloud account. This arrangement is called customer-owned storage. Retiring a Google Cloud bucket takes three steps, and performing them out of order can lose data.

**First, clear the open Safety Cases.** For every workspace on the bucket, respond to its open Safety Cases and wait for them to close. Your responses are files in the bucket, and Anthropic might never read a response file if the workspace's bucket is changed or removed too early.

**Step 1: take every workspace off the bucket.** You can do this on each workspace's Data retention page in the Claude Console, or by detaching the bucket through the Admin API.

**Step 2: confirm that writes have ended.** From each workspace, send test requests that contain no sensitive data, and list the bucket until new objects stop arriving.

**Step 3: remove Anthropic's grants, and only those.** Stop any pipeline that applies the Terraform setup file. Then talk to your Anthropic account team and wait for an answer. Anthropic keeps needing access after its last write, because it reads what is stored and deletes what has expired. Remove the grants once the team confirms that Anthropic no longer uses the bucket.

Organizations on Claude Models on Google Cloud (Anthropic managed) should finish this whole sequence before canceling the subscription or deleting the project. A workspace stays on its bucket after either action.